# Three ways the Masnet plugin acts, compared

The Masnet plugin for Claude, built for Chile's public procurement, can do more than look up tenders. Its Claude marketplace listing describes three kinds of action, and each carries its own condition.

| Kind of action | What it covers | Condition |
|---|---|---|
| Leaving | Notes, reminders and marks | The user authorizes it, and the items can be undone for 24 hours |
| Preparing | Emails, decisions, bid lines and quotes | The user authorizes it and confirms the items in Masnet |
| Proposing | Changes to the company's configuration | Only with an Administración (administration) connection |

The first two rows differ in what is left to the user. A note, reminder or mark is something the plugin leaves, with a 24-hour period for reversing it. An email, decision, bid line or quote is something the plugin prepares, and confirming it is the user's step in Masnet.

Two skills are relevant here. The masnet-acciones-y-propuestas skill is for doing things in Masnet on the person's behalf. It applies when someone asks to note something, to be reminded of something, to mark tenders or save them in a folder, to save a filter, or to undo an action.

Configuration has a separate skill, masnet-configuracion, with a narrower audience. It is meant for an administrator who asks to create, change or remove something in Configuración, Masnet's configuration area, with tags as one example. The skill proposes those changes, and it does so only over an Administración connection.